Send to Claude is the checkbox that directs a comment on a Claude Slides deck to Claude, so it can change one part of a slide. Turn on comments, click the chart or text you want changed, write your request, keep Send to Claude checked, and post it. Claude makes the change and replies in the comment thread. You need edit access to the deck to send a comment to Claude.